**Two ways a compacting client hits a 400 on a thread**

Code ported from an unthreaded Claude Messages API loop may still set the `compaction` parameter. It may instead include a `compaction` block while sending the `compact-2026-09-04` beta header. Once the request also has a `thread` field, either one results in a 400. The reason is that message threads (beta, `message-threads-2026-08-12`) are append-only and don't offer compaction on demand. A new create request that carries your own summary as an ordinary message is the supported route.